A plant manager glances at a dashboard, reads "3 open" and asks whether the site really has only three unresolved quality problems. It may have more. The page is the Quality Register maintained by the `ncr-writeup` skill in the Claude for Manufacturing plugin, and its banner states the limit: "Tracks NCRs run through this plugin since [date]. Not your full quality library." An NCR is a nonconformance report, and the banner exists because a manager seeing an open count would otherwise assume that it covers everything.

The register has other limits too. It is not a system of record and not an approval gate, since each row carries the NCR's own approval state. It holds each NCR by reference, never the document itself, and nothing in it reaches a customer.